# How to let Cowork (local mode) reach a package registry

Cowork in Claude Desktop runs shell commands in a virtual machine (VM) on the member's computer. An Owner decides in the organization's settings which hosts that VM can reach. These steps are for a Claude Enterprise organization with the HIPAA configuration applied.

The most restricted state is the **Allow network egress** toggle turned off. The VM can then reach `anthropic.com` and `claude.com` hosts and, if Cowork monitoring is set up, the organization's OpenTelemetry collector. A package registry is out of reach.

To open access, ask an Owner to do the following:

1. Go to **Organization settings > Capabilities** and find **Code execution**.
2. Turn on **Allow network egress**. Check this even if it was on before. Applying the unified HIPAA configuration, including a move from the earlier one, turns the toggle off unless an Owner accepted its terms. It can turn off other settings as well.
3. Under **Domain allowlist**, select a preset list of domains. **All domains** is unavailable with the HIPAA configuration applied.
4. Under **Additional allowed domains**, add each domain that the organization needs.

If step 4 seems to change nothing, return to step 3. When **All domains** was still selected at the time the HIPAA configuration was applied, the VM stays limited to `anthropic.com` and `claude.com` hosts (plus the collector, where Cowork monitoring exists), and **Additional allowed domains** entries are ignored. Selecting a different **Domain allowlist** option undoes this, and selecting it beforehand avoids it.